# Questions and Answers on the Postman Connector for Claude

**What does the Postman connector claim to do?**

Its listing in the Claude marketplace says that Postman's MCP server lets users prompt AI to automate work in Postman. The areas that it names are collections, environments and workspaces, followed by "and more."

**Which listed tools go beyond the three areas that the description names?**

Requests and responses are two object types that appear in the list of tools, meaning the connector's named operations, although the description does not mention them by name. Each type has four tools.

**What are the request tools?**

The connector includes `createRequest`, `updateRequest`, `deleteRequest` and `getRequest` for Postman requests.

**What are the response tools?**

Postman responses have a matching set, made up of `createResponse`, `updateResponse`, `deleteResponse` and `getResponse`. Requests and responses together account for eight tools.

**How are workspaces covered?**

Workspaces are one of the areas that the description names directly, and the listing gives two tools for them: `createWorkspace` and `updateWorkspace`.

**How does that differ from requests and responses?**

All three types have a create tool and an update tool. Requests and responses also have a delete tool and a get tool, whereas the listing shows neither of those for workspaces. A user planning workspace work from the listing has those two workspace tool names to go on.